`cma-server` is the name that self-hosted Claude Managed Agents uses in releases after 0.15.0. Releases up to and including 0.15.0 used `cma-onprem` in its place. If a Kubernetes deployment was first installed on one of those older releases and its server values file sets `earlierNames: true`, its objects keep the older names through every upgrade. Documented commands are written with the newer names, so replace each affected object name with the one in your cluster before running the command.